# Questions and Answers on Planning a Zoom QSS Project

These answers come from the QSS monitoring use case in the partner-built Zoom plugin for Claude. QSS is Zoom's Quality of Service Subscription, a feed of meeting-quality telemetry.

**Which goals does QSS serve?**
Five are listed. A team can track network quality across its whole organization, diagnose call quality issues as they happen, plan capacity by studying bandwidth usage patterns, monitor meeting quality for SLA compliance reports, and alert IT proactively when quality gets worse.

**Does QSS say anything about participants' hardware and connections?**
Yes, through its usage metrics. They report the device type and model, the network type and quality, the signaling region (the region of the connection), the version of the Zoom client, audio I/O (information about the audio device) and video I/O (information about the camera).

**How does a team get started?**
Setup has three steps, in order. The team asks Zoom sales to add QSS to the account. It then subscribes to QSS events under the app's Event Subscriptions. Finally, it handles the incoming events at its webhook endpoint.

**Which of the plugin's skills does the work draw on?**
Two skills are marked as needed. Receiving QSS events is the job of the `webhooks` skill, and the `zoom-rest-api` skill covers the QSS API endpoints.